A tabletop game designer uses an agent to balance card decks. On Monday it writes simulation scripts and result tables, and on Thursday the designer asks for one more run. The developer behind the tool assumes that every follow-up must re-upload Monday's files, because the pod that ran them is long gone.

With self-hosted Claude Managed Agents on Kubernetes, that upload step is unnecessary. Each session runs its shell and file tools in a sandbox pod, but its `/workspace` directory sits on a volume that belongs to the session. The chart's defaults make that volume 10 GiB. When the pod goes away the volume remains, so Thursday's message finds the scripts if the agent saved them under `/workspace`.

The volume isn't permanent. Archiving or deleting the session frees it, an error that ends the session usually does too, and so can a `dispatcher.retentionDays` setting.